**Per-message effort: every cached token still read**

Per-message effort changes left the prompt cache whole in Anthropic's test of October 20, 2026, on the Claude Messages API. The models were Claude Fable 5.1, Claude Opus 5.5, Claude Sonnet 5.5, and Claude Haiku 5.5, with adaptive thinking, no tools, the 5-minute cache, a breakpoint on the system prompt, and automatic caching. On a conversation of about 101,000 tokens, the request carrying the change read all of them from the cache and wrote none, the same result as a request with no change.